The clinical-trial-protocol skill in the anthropics/healthcare GitHub repository includes an implementation requirement to "Handle errors gracefully". If a step fails, Claude is to give the user the option to retry or exit. If the MCP server used for protocol research is unavailable, Claude is to explain how to install it. The requirement also notes that all progress is saved automatically in waypoints, the files the skill keeps in its `waypoints/` directory.